**Both Sonnets default to `high` effort, so upgrading from 4.6 to 5 with default settings gets me the same tier of smarts. Yes?**

The default label matches, but the intelligence behind it doesn't. Effort, the parameter that balances intelligence against token spend, is `high` by default on Claude Sonnet 4.6 and on Claude Sonnet 5. The rough mapping for a migration is:

| Claude Sonnet 5 | Comparable Claude Sonnet 4.6 level |
|---|---|
| `medium` | `high` |
| `high` | `max` |

Staying on the default therefore gives you something comparable to Claude Sonnet 4.6 at `max`. If Claude Sonnet 4.6 at `high` was enough for your workload, `medium` on Claude Sonnet 5 is the comparable setting. Treat the mapping as approximate, and experiment with levels on your own tasks.